**Live sharing and app connections in Claude artifacts**

Live sharing is the one exception to how Claude artifacts handle connected apps such as Slack or Google Calendar. A live-shared artifact shows results from the connection of the editor who shared it. In every other case, each person connects their own apps, and that holds even for an artifact that was shared with them or published. Connecting apps to artifacts, the dashboards and interactive tools Claude creates, is available on Pro, Max, Ultra, Team, and Enterprise plans in Claude on web and desktop.